**Q: I assume the Sentry autofix quickstart won't turn a branch that touches our GitHub Actions workflows into a pull request. Is that so?**

Yes. In the Sentry autofix quickstart (`managed-agents/sentry-autofix` in anthropics/claude-quickstarts), the host server, which opens pull requests on the agent's behalf, refuses any branch that changes anything under `.github/`. The rule covers that whole directory.

The reason is timing. A workflow file added on a pushed branch can run in GitHub Actions before anyone has reviewed it, and human review of the pull request is the checkpoint this quickstart relies on. Its setup requirements also say to leave the Workflows permission off on the fine-grained GitHub token.